About 27 minutes was the longest that the Claude Agent SDK for TypeScript kept trying to reach certain remote MCP servers after a drop, until version 0.3.327 raised the period to about a day. A server on another machine, addressed by its hostname over https, could therefore be away for hours and still be retried. The longer period applied to most servers of that description rather than every one, and the attempts are the SDK's background retries.